**What to hand a colleague who has tried Claude Code once**

A teammate who has experimented with Claude Code but does not yet use it daily benefits from a short list of habits. They can supply context with @-references, review the plan before the edit in plan mode, teach Claude the repository with `/init` and `CLAUDE.md`, and reuse workflows as skills. They can also get notified through a Stop hook, paste failing tests back, and state an edit's scope. All seven appear in one table, built to be pinned in a team channel or passed along separately: the Claude Code champion kit's quick-reference sheet.